Halfway through a long test run, the desktop app that launched it crashes. Renée, the QA tester watching, wants to know whether the restricted test process and its children are still running somewhere on her Windows machine.

With Anthropic Sandbox Runtime (srt) on Windows (alpha), they are not, because a sandboxed command does not outlive its session. `srt-win exec` watches the process that started it. If that process is killed or crashes while the command runs, the command and everything it started are terminated at once, and `srt-win exec` exits 26. Code that interprets the failure through `parseWindowsSandboxError` gets `session_ended`.

The rule supports a guarantee that srt's profile read grant depends on. The grant changes only while no session or command is running, and "no session is running" means that no sandboxed process is.